Six questions frame a clinic supervisor's practice-area guide in Anthropic's legal-clinic plugin. When should the skill teach and when should it do, given a default plus overrides by document type? Which local rules, forms and deadlines must all students know? What reading level suits client communications? When is sign-off required? What are the 3–5 commonest student mistakes, and how should the skill catch them? What must students know about ethics rules, confidentiality and their scope of authority before touching a case? Together they form the checklist offered by `/legal-clinic:build-guide`.